**A turn came back with `stop_reason` `refusal` but there's a tool call in it. Run it or not?**

Never run it. A refusal can cut a `tool_use` block off partway through its input, so the arguments may be incomplete. With the streaming beta tool runner in the Claude TypeScript SDK (`client.beta.messages.toolRunner`, `stream: true`), break out of the outer loop as soon as the turn's final message shows the refusal:

```typescript
for await (const messageStream of runner) {
  for await (const event of messageStream) {
    // handle events
  }
  const message = await messageStream.finalMessage();
  if (message.stop_reason === "refusal") break;
}
```

`@anthropic-ai/sdk` releases before 0.121.0 execute that turn's tools anyway if your code doesn't stop them.